The Revyl plugin for Claude does not build apps or run tests. Its marketplace listing states that both activities stay in the Revyl CLI, Revyl's command-line interface. The plugin covers other work, such as listing apps and their latest builds, starting and stopping live iOS and Android cloud devices, and capturing screenshots of a running device.